After switching to her own configuration object, a developer at a cosmetics shop finds that no change ever goes live; every apply is held. The explanation lies in one setting of the merchant-mcp-server in Anthropic's anthropics/commerce-agents repository. Its `default_config` sets `require_host_approval=False`, because on the Managed Agents path the approval is the platform's `always_ask` prompt on `apply_change`, the live write tool. A custom `MerchantAgentConfig` passed to `build_server` is used as given, so the default's choice does not carry over. Her config must also contain:

```python
require_host_approval=False
```

Without it, every apply is held. The server prints a notice about this at startup, so the startup output is the first place she can check.